**Q: Where do the decisions from the commerce agent scaffold interview end up, and does anything use them later?**

Once you approve the plan, the commerce-builder plugin's `/scaffold-commerce-agent` command tells Claude to write it into your project's `CLAUDE.md` under this heading:

```
## Commerce agent decision record
```

When you build both a shopping agent and a merchant agent, each gets its own subsection. The record includes `domain_search_notes` and `domain_rules`. It states the auth mechanism and where the principal (the user or merchant identity) comes from, but it never holds a credential. Two other commands in the plugin, `/add-commerce-flow` and `/author-commerce-evals`, read the record, so it is updated whenever a decision changes.